**Running an MCP server in-process from Python**

An MCP server can run in-process with a Python Agent SDK application. The function that builds the configuration for such a server is `create_sdk_mcp_server()`. What it creates is a dict carrying the server object under `instance`, a string under `name`, and the literal `"sdk"` under `type`. The type that describes this dict is `McpSdkServerConfig`.

```python
# config is an McpSdkServerConfig created by create_sdk_mcp_server()
config["type"]      # "sdk"
config["name"]      # str
config["instance"]  # the MCP Server instance
```